`kubectl -n mcp-tunnel get pods,secrets` is the check that follows Secret deletion when a Claude Enterprise MCP tunnel is removed from Kubernetes. Its output should contain nothing from the install, with one exception: renewal pods that stay on Argo CD. If a failed setup Job or its pods remain, delete the Job and its objects:

```bash
kubectl delete job,sa,role,rolebinding,netpol -n mcp-tunnel \
  --field-selector metadata.name=mcp-tunnel-setup
```

For an install with another name, substitute it for `mcp-tunnel`.